A patent-research startup is writing a roadmap and has to say how long each Claude Fable and Claude Mythos version in its settings menu can be counted on. The developer has been guessing from version numbers.

Anthropic's model status table lists six such models as Active, meaning fully supported and recommended, with tentative retirement dates that come in pairs:

| Models | Retirement not sooner than |
| --- | --- |
| `claude-fable-5-2`, `claude-mythos-5-2` | November 9, 2027 |
| `claude-fable-5-1`, `claude-mythos-5-1` | September 1, 2027 |
| `claude-fable-5`, `claude-mythos-5` | June 9, 2027 |

Each date is the earliest point for retirement, not a fixed shutdown day, and none of the six has a deprecation date. The 5.2 pair has the latest floor. These dates apply to Anthropic-operated platforms such as the Claude API; partner-operated platforms set their own. The similarly named `claude-mythos-preview` is Deprecated, not Active.